**I assumed a `SessionStart` hook was the standard way to give Claude Code the same project notes every time I open it. Is that right?**

For context that should be there at every session start, consider CLAUDE.md before writing a hook. A `SessionStart` hook can add text to Claude's context, since Claude Code passes along whatever plain text the hook's command writes to stdout. With the `compact` matcher, the hook re-injects important details after compaction, the step where Claude Code summarizes a full context window and may lose information. So the choice depends on timing: a `SessionStart` hook matched on `compact` covers the moment after each compaction, while CLAUDE.md is the option to weigh when you want the notes on every start.